# Decision guide: which Go SDK should your `ant` build use?

The `ant` CLI for the Claude Platform is built on the Anthropic Go SDK (github.com/anthropics/anthropic-sdk-go). In the anthropics/anthropic-cli repository, the `./scripts/link` script links the CLI against another version of that SDK. The right form of the command depends on where that version is.

**The version is in a repository.** Give the repository path, an `@`, and the version. A branch, a git tag or a commit hash can each serve as the version.

```sh
$ ./scripts/link github.com/org/repo@version
```

**The version is a local copy.** Pass the path to it.

```sh
$ ./scripts/link ../path/to/anthropic-go
```

**The local copy is at `../anthropic-go`.** No argument is needed, because the script defaults to that location when it is given none.

```sh
$ ./scripts/link
```

**The link is no longer wanted.** A separate script reverses it.

```sh
$ ./scripts/unlink
```

To build and run the CLI from source in the same repository, a contributor uses the `scripts/run` script. The example in the contributing guide is:

```sh
$ ./scripts/run messages create --help
```

In short, a branch, tag or commit calls for the `@version` form, a folder on disk calls for a path, and the default of `../anthropic-go` applies only when the argument is left off.